Preparing a lunchtime talk about his chess club's game-analysis agent, a developer drafts a slide of platform trivia. One bullet guesses that an agent limited to local file tools, with the web tools left out, might count as eligible under the US health-information law. A friend suggests checking it.

The guess is wrong. Claude Managed Agents (beta) is not eligible for HIPAA, and that status applies to all Managed Agents sub-features. The agent toolset, meaning the built-in tools such as `read`, `write`, `glob`, `bash`, `web_fetch` and `web_search`, is one of them, so trimming the tool list does not change the status. The corrected bullet should also keep HIPAA apart from zero data retention (ZDR). Managed Agents is ineligible for ZDR too, but with an exception for self-hosted Managed Agents under Legacy ZDR; that exception concerns ZDR only.